`kubectl get sandboxclaims` with custom columns lists each sandbox of a self-hosted Claude Managed Agents environment on Kubernetes alongside its session and creation time, so you can pick the ones whose `/workspace` files to copy in a restore. Put the environment's namespace after `-n`:

```bash
kubectl -n cma get sandboxclaims -o 'custom-columns=NAME:.metadata.name,SESSION:.metadata.labels.anthropic\.com/session-id,SANDBOX:.status.sandbox.name,CREATED:.metadata.creationTimestamp'
```

The sandbox's name appears under `SANDBOX`. Google Kubernetes Engine (GKE) differs: query `sandboxes` in place of `sandboxclaims`, and read the name from `NAME`.